A design system in Claude, which is a company's design decisions recorded for reuse, is applied when Claude makes decks, designs and prototypes. Its colors, type styles and fonts carry over to all three kinds of work. Designs and prototypes can also use the team's real components, provided the design system includes them. This is a beta capability of Pro, Max, Ultra, Team and Enterprise plans and isn't part of the Free plan.